**I wanted a nightly Claude Code job, left the repo blank, set a schedule, and apparently got a chat task. What happened?**

Most likely the **Repository** row in your **New scheduled task** dialog read **Picking a repository makes this a Claude Code task**. When that message is shown, the repository decides what kind of task you get. Select one, and the task runs Claude Code in a cloud session. Skip it and add only a schedule trigger, and you create a scheduled task for claude.ai chat. For your nightly coding job, pick at least one GitHub repository in that row before you click **Create**. Cloud scheduled tasks in Claude Code are in research preview.